A finance director is reviewing a request for software that monitors the company's AI agents. The company already has a commitment with Anthropic, and she wants to know whether the new purchase needs its own budget line or can draw on that agreement. The requested product is Datadog Agent Observability, and it is available through the Claude Marketplace. The purchasing terms shown there state: "If you have an existing Anthropic commitment, you can apply it here." The condition is that the commitment already exists, which is true for her company, so it can be applied to this product. For the next step, the listing invites buyers to contact the team to find the right path for their organization, so she asks her procurement lead to make that contact.